**Q: Oops, I committed the client ID of our Sign in with Claude app to the repo. Is that a leak?**

No. The client ID is public, and you can read it on the OAuth app's page in the Claude Console. The value to protect is the client secret, which a confidential client (an app with a back end) can use to authenticate. You get it by clicking **Create client secret** on the app's **Client authentication** tab and following the prompts. The Console displays the secret only once, so copy it at that moment. Store it on your back end and keep it out of your source code. Signing in with Claude is a Beta Service, and its behavior can change during the beta.